To have later Messages API requests with the same prefix reuse cached content, a Python SDK call needs one extra argument beside `model`, `max_tokens`, `system` and `messages`. That argument is `cache_control`, set to `{"type": "ephemeral"}`, and it switches on automatic prompt caching. The last line below outputs the usage reported for a `claude-opus-5-6` request.

```python
client = anthropic.Anthropic()

response = client.messages.create(
    model="claude-opus-5-6",
    max_tokens=1024,
    cache_control={"type": "ephemeral"},
    system="You are a helpful assistant that remembers our conversation.",
    messages=[
        {"role": "user", "content": "My name is Alex. I work on machine learning."},
    ],
)
print(response.usage.model_dump_json())
```